**Our batch config still points at Claude Fable 5. Would switching to 5.1 or 5.2 save us anything on token rates?**

Only the move to 5.2 would. Claude Fable 5 and Claude Fable 5.1 have identical Message Batches API prices: $5 / MTok for input and $25 / MTok for output, where MTok means million tokens. Claude Fable 5.2 is the cheapest of the three, at $4 / MTok input and $20 / MTok output, which is 20 percent lower on both sides.

As a worked example, take a batch with 20 million input tokens and 2 million output tokens. It costs $150 on Fable 5 or Fable 5.1 ($100 plus $50), and $120 on Fable 5.2 ($80 plus $40).